Before the pilot begins, during the pilot phase, and in production: these three stages order the seven considerations that an enterprise should settle, chronologically, when it moves AI from a pilot into production use. Anthropic and Accenture laid out this sequence in their guide "Deploying AI from pilot to production," which Anthropic announced in September 2026.